**Keeping a neighborhood noticeboard usable**

A neighborhood classifieds app lets anyone post a listing or reply to one. Its founder deletes scam ads and abusive replies by hand from his phone each evening, and the backlog now survives until morning. He wants some posts filtered out and a broader way of keeping discussions in order.

Both needs fall under Anthropic's content moderation guide, one of five production guides to common Claude use cases. The guide covers using Claude for content filtering and for general content moderation, and it presents techniques and best practices for doing so. Screening out scam ads is a filtering task, while overseeing the replies is moderation in the wider sense. He can read that single guide before designing how Claude will review listings and replies in the app.